**Q: Halfway through a message thread I want different fallback settings. Can I edit `fallbacks`, or is it locked once the thread exists?**

You can edit its value, but you can't change whether it's there. On the Claude API, a message thread (a Messages API beta with the `message-threads-2026-08-12` header on every request) needs the server-side `fallbacks` field on every request or on none. Sending a different value on a later continue request is fine. Adding the field to a thread created without it, or dropping it from a thread created with it, returns a 400 with the error code `thread_fingerprint_mismatch`.

That error comes before the model runs, so no tokens are used and the thread is unchanged. Resend with the field present or absent as before, or start a new thread with the setup you want.